# Code review: local worker setup for self-hosted Claude Managed Agents

A teammate submitted these commands for a local experiment with a worker, the process that runs an agent's tools for a self-hosted Claude Managed Agents server. All of them run in one terminal.

```bash
echo "$ANTHROPIC_API_KEY" | ./cma-server-admin bootstrap \
  -base-url http://127.0.0.1:8400 -name my-env -key-file -
# paste the three export lines here
INPUTRC="$HOME/cma-workspace/worker.inputrc" \
  ant beta:worker poll --workdir "$HOME/cma-workspace"
```

**The bootstrap call is right.** Environments and environment keys for your own workers come from the admin CLI `cma-server-admin`, run from the top of the release archive. The Claude Console isn't used for this.

**Nothing saves the key.** Besides the exports (`ANTHROPIC_BASE_URL`, `ANTHROPIC_ENVIRONMENT_ID`, `ANTHROPIC_ENVIRONMENT_KEY`) and a start command, the output gives the key's `etok_...` ID and expiry. The `sk-ant-oat01-...` key is displayed a single time and lasts 365 days. Store key, ID, and expiry in the secret manager, and replace the key before it expires.

**The worker inherits the server API key.** Run the exports and the worker in a new shell without `ANTHROPIC_API_KEY`.

**The working directory is never created,** and the worker won't create it.

**The inputrc file is in the wrong place.** The agent's file tools could rewrite it inside the working directory. Its job is to disable completion, so that tabs in commands survive.

**Two variables are missing.** Without `histchars=`, the `bash` tool's shell treats `!` as a history reference. `HISTFILE=/dev/null` keeps it from reading or writing a history file.

The corrected start, which also replaces the command that `bootstrap` prints:

```bash
mkdir -p "$HOME/cma-workspace" "$HOME/.config/cma"
cat > "$HOME/.config/cma/worker.inputrc" <<'EOF'
$include /etc/inputrc
set disable-completion on
EOF
histchars= HISTFILE=/dev/null INPUTRC="$HOME/.config/cma/worker.inputrc" \
  ant beta:worker poll --workdir "$HOME/cma-workspace"
```